**Worked example: reading a content limit on an Anthropic telemetry destination**

An engineer reads an OpenTelemetry destination through `anthropic_telemetry_destination`, a data source in the public beta Anthropic Terraform provider. A destination is an organization's OTLP/HTTP endpoint that receives spans from the workspaces it covers. Suppose the data source returns these two values, where 4096 is an illustrative number:

- `traces.content_mode` is "metadata_only".
- `traces.max_content_bytes` is 4096.

First comes the mode. The String `traces.content_mode` says what the exported spans contain, and it is either "metadata_only" or "content". This destination has the first of those values.

Next comes the limit. The Number `traces.max_content_bytes` is the most bytes of content that one exported span can contain. Content here has a defined meaning: model prompts and responses, and tool inputs and outputs.

The two values are consistent with each other. A destination in `metadata_only` mode keeps its `max_content_bytes` value, and the value applies once `content_mode` is `content`. For now, the 4096 is only retained.

Suppose a later read shows `traces.content_mode` as "content" with the same limit. A span whose content is longer than 4096 bytes is then shortened by the API to 4096 bytes before the API delivers it.

In a final variation, `traces.max_content_bytes` comes back as `null`. That result does not mean spans can be any size. It means that only the API's maximum applies.